**`session.thread_status_idle` versus `session.thread_status_terminated`**

`session.thread_status_terminated` and `session.thread_status_idle` describe two different conditions of a session thread in Claude Managed Agents (beta). Idle means the thread's agent is awaiting input. Terminated means the thread accepts no further input. A thread can terminate because it was archived or because it hit an unrecoverable error, for example, and an advisor thread also terminates when its consultation ends.